About $0.03 per minute is what QuickDesign's README quotes for burning karaoke-style auto-subtitles into a video, a job done with ElevenLabs ASR (automatic speech recognition) and libass. The default preset is bottom-positioned text in Montserrat 65px bold with a yellow highlight and 5 words per line. Five styles are offered through `--style default|tiktok|minimal|karaoke|reels-pop`. Videos stored locally get auto-uploaded to R2. The QuickDesign CLI (`@quickdesign/cli`) exposes this feature as `quickdesign video subtitle <video>`.